A consultant who travels often has added Popcorn, the Claude marketplace plugin that connects a phone number to Claude and makes calls. She isn't sure how to word a request.

The Popcorn listing offers four prompts under "Try asking":

- "Call Sky Tours in Rio and ask in Portuguese if we can move our booking to Tuesday."
- "Call the camera shop in Tokyo when it opens and ask if they have the lens in stock."
- "Call these three restaurants and see who has a table for six on Friday."
- "Who called while I was on my flight, and what did they need?"

The first sets a language, the second ties the call to opening time abroad, and the third covers several calls in one request. The fourth looks back at incoming calls. The three outgoing prompts each say who to call and what is needed.